**Q: When I use Claude inside Google Docs, what gets sent, which terms cover it, and is my writing used for training?**

Claude for Google Workspace (in beta) sends content from the open file, your messages, and any files you attach to Claude so that it can generate a response.

The governing terms depend on your plan. On Team and Enterprise, they are your organization's Commercial Terms and Data Processing Addendum. On Pro, Max, and Ultra, they are the Consumer Terms and Privacy Policy.

Anthropic does not use this content to train its models. Its use of data received from Google Workspace APIs adheres to the Google API Services User Data Policy, including the Limited Use requirements.